**Where a language server should write its logs**

A language server connected to Claude Code through a plugin must keep log lines away from the channel that carries its protocol messages. Claude Code treats the server's stdout purely as LSP protocol, with a ceiling of 32 MiB on a message body and 64 KiB on message headers. Log text does not belong there. The correct destination for anything the server logs is stderr.